`xdg-open` is the Linux command, provided by most desktop environments, that passes a URL to its registered handler. It can open a Claude Code deep link (a `claude-cli://` URL) from the shell:

```bash
xdg-open "claude-cli://open?repo=acme/payments&q=review%20open%20PRs"
```

When it works, a new terminal window opens with Claude Code running and the prompt pre-filled. On a Linux system without a desktop environment, however, `xdg-open` may have nothing to dispatch the link to, so the command can run and still open nothing.